**Fields of a `computer_toolset_20260801` entry**

A `computer_toolset_20260801` entry, the computer toolset in the Claude API's beta Messages API, carries only three fields: `type`, `configs` and `cache_control`. The options `display_number` and `enable_zoom` are single-tool options, found on a definition such as `computer_20251124`, and they are not fields of a toolset entry. Of the three fields, `configs` and `cache_control` are optional and may be null.

```json
{
  "type": "computer_toolset_20260801",
  "configs": {},
  "cache_control": null
}
```